A consultancy's weekly report always shows exactly 20 Plugin collections, although Marcel, who wrote the script, knows that staff have created more.

His script reads only the first page. List Plugin Marketplaces in the Claude Plugins API returns 20 items by default (`limit` ranges from 1 to 1000), and each response carries `next_page`, a token or null. To get the following page, Marcel passes that token as the `page` query parameter:

```bash
curl "https://api.anthropic.com/v1/organizations/plugin_marketplaces?page=page_MjAyNi0wOS0xNlQxNDowNTowOVo" \
    -H 'anthropic-version: 2026-10-21' \
    -H "Authorization: Bearer $ANTHROPIC_API_KEY"
```

He repeats this while a token comes back, staying within the organization's 300 requests per minute, which all Plugins API `GET` and validation requests share. Only Claude Enterprise organizations can use the API; Claude Platform (Claude Console) organizations and those with HIPAA readiness enabled cannot.